Delegating to several Claude Code instances, getting good at checking for common mistakes, and communicating ideas effectively: those were the three parts of the job as one startup CTO saw it in November 2025. He likened the experience to handing all his ideas and tasks to a co-worker who makes mistakes frequently. The comparison came from Christopher Minge, a former Google employee and the technically trained member of Vulcan Technologies' three-person founding team.